**Q: I'm new to this and a little nervous about kicking off a five-phase setup with an AI. Once I start the On-Call Kit setup, how do I know what's coming and where I get to stop it?**

A: Each setup phase in Anthropic's On-Call Kit (anthropics/oncall-kit) follows an identical rhythm with three parts. It begins with a four-line briefing that covers what happens, how long it takes, what changes, and what the gate will ask. The work of the phase comes next. The phase then ends in a hard stop, the gate, where setup waits for your sign-off. This holds for Discover, Mine, Interview, Validate and Install alike, so that, in the README's words, "Nothing rolls into the next phase on momentum."